A training company's engineer wants to set up a library of recorded lessons and keeps looking for it under the paths for individual events. The search fails because Video On-Demand (VOD) channels in the Zoom Events API sit under a hub, so the path takes a `{hubId}` and no `{eventId}`. The Zoom plugin, a partner-built Claude plugin in Anthropic's knowledge-work-plugins repository, lists the two collection-level operations in its Events reference:

```
GET  /zoom_events/hubs/{hubId}/vod_channels   getVODChannels
POST /zoom_events/hubs/{hubId}/vod_channels   createVodChannel
```

Sending GET returns the hub's channels, and sending POST creates a new VOD channel. The two operation IDs capitalise the abbreviation differently, `VOD` in one and `Vod` in the other. Both paths are appended to `https://api.zoom.us/v2`.